An action taken in the Claude Console may leave no trace in your AWS logs if you use Claude Platform on AWS. The cause is routing. Console requests that go directly to Anthropic never pass the AWS gateway, so they fall outside what can be captured. The AWS service with this boundary is CloudTrail, which is able to log every request that does travel through the gateway.